A `400` response when archiving a service account or a federation issuer in Claude Platform's Workload Identity Federation (WIF) occurs while a live rule still references that resource. Federation rules bind issuers to service accounts, so either side can be held this way. Clear the block by archiving the referencing federation rule, and retry the Admin API archive call afterward.